After one click in a freelance-bookkeeping app's admin page, a burst of notifications arrived: one about a client's group of saved logins and one more for every login inside it. The developer suspected duplicates.

They are expected. In Claude Managed Agents (beta, header `managed-agents-2026-04-01`) the group is a vault and each login is a vault credential. Archiving a vault emits `vault.archived` plus a `vault_credential.archived` event for each underlying credential. Deleting it emits `vault.deleted` plus a `vault_credential.deleted` event for each one.

The credential webhooks are `vault_credential.created`, `vault_credential.archived`, `vault_credential.deleted` and `vault_credential.refresh_failed`. The archived and deleted events fire both when someone acts on a credential directly and when its vault is archived or deleted, so one pair of handlers keeps a per-credential list correct in either case. After a deleted event there is no object left to fetch, and the event itself is final.